monday.com is used by more than 250,000 companies to manage their work, according to an August 2026 claude.com article. Its customers range from small and midsize businesses to Fortune 500 organizations. At its launch, more than a decade before that article appeared, the company's core product was a visual interface that helped teams automate workflows and manage projects.